Imagine an agent that runs on a schedule every night, and one night the run never starts a session. To catch that kind of failure in Claude Managed Agents (beta), listen for two webhooks instead of one. Their names are `deployment.paused` and `deployment_run.failed`. Check the signature whenever either of them is delivered to you.